A freelance transport analyst named Tunde has been hired to show a town council where its bus routes run and how ridership changes by month. His project in Evidence.dev needs a map, several charts and controls that councillors can adjust, and he would like to know whether a single add-on for his AI coding agent deals with all of those areas.

Evidence Skills by Devkind, a plugin in the Claude marketplace, offers unofficial Agent Skills for Evidence.dev that cover six areas: charts, inputs, maps, data sources, the CLI (command-line interface) and custom components. Tunde compares his needs with that list. The route display falls under maps, the monthly ridership figures under charts, and the adjustable controls under inputs. Data sources, the CLI and custom components are on the list too. Devkind makes the plugin and intends it for AI coding agents.